The Transports Working Group is one of the working groups of the Model Context Protocol (MCP). Its mission is to evolve MCP transport bindings, along with the protocol architecture that sits next to them, which its charter calls transport-adjacent protocol architecture. Four qualities guide that work: implementations should stay interoperable, scalable, reliable and easy to operate. The mission covers both local and remote deployments of MCP.